Code that calls the Claude API behaved one way last month and behaves differently now, though nobody edited it. One thing worth ruling out is a changed default or parameter on the platform side. That check needs a record with dates, covering additions and changes to models, features, parameters and defaults. Claude Platform keeps that record at `https://platform.claude.com/docs/en/release-notes/overview.md`, under the title Release Notes.